While a yoga-studio booking company moves its Claude Enterprise connection to the right destination, an administrator notices the install's signing authority listed there as revoked. The developer would like to leave it for next week's cleanup.

It can't wait. During a domain or ID correction on a Claude Enterprise MCP tunnel with a setup-issued server certificate, an Owner (Owner or Primary Owner) may find the install's certificate authority (CA) fingerprint revoked under **Certificates** on the correct tunnel. In that case, replace the CA that setup created now. Requests fail on any install that still uses a revoked CA.

Record the old fingerprint. It is the one to use in two later cleanup steps when a wrong tunnel is involved: comparing CA fingerprints with that tunnel's installs, and revoking credentials there. Keep the CA on the wrong tunnel if another install there prints the same fingerprint.